**Five mistaken beliefs about the Anthropic C# SDK, corrected**

**"The `Anthropic` package on NuGet is a community project."** That was true of versions 3.X and below, which were the tryAGI SDK. From version 10+ the package is Anthropic's official SDK for C#. Teams that still depend on the earlier client need to point their reference at `tryAGI.Anthropic`, where it moved.

**"`AnthropicClient` only works if I set `ApiKey` or `AuthToken`."** Neither is compulsory. A CLI sign-in or Workload Identity Federation can supply a credential that the client finds without those properties. When no credential is available at all, the Claude API returns a 401 error.

**"An API key is always the only thing a request needs to identify."** There is an exception. With a personal or service account key scoped to the organization, send the workspace ID in the `anthropic-workspace-id` request header. The C# SDK has a per-request option for choosing the workspace.

**"`WithOptions` reconfigures my client."** `WithOptions` applies a modified configuration temporarily and leaves the client or service it was called on as it was. It is available on any client or service, and it reuses the existing connection and thread pools.

**"Every method ending in `Streaming` has a plain twin."** `client.Messages.CreateStreaming` does pair with `client.Messages.Create`, but the suffix marks every streaming method, including those with no non-streaming variant. What such methods share is that they return a stream of response chunks, generally backed by SSE or JSONL, each of which can be processed on arrival.